# Spot the errors: a draft network table for an MCP tunnel stack

An engineer planning an MCP tunnel on Claude Platform (research preview) drafted this connectivity table. Each row contains a mistake.

| Row | Component | Destination | Port | When |
| --- | --- | --- | --- | --- |
| A | cloudflared | `198.41.192.0/19`, `2606:4700:a0::/44` | 7844 TCP | Runtime |
| B | Setup component | `api.anthropic.com` | 443 TCP | Provisioning only |
| C | cloudflared | Upstream MCP servers | As configured | Runtime |
| D | Tunnel edge | cloudflared, inbound | 7844 | Runtime |

Some background helps. Traffic leaves Anthropic, arrives through cloudflared (Cloudflare's open-source connector), passes to Anthropic's proxy, and ends at the Model Context Protocol (MCP) server selected by hostname. cloudflared and the proxy form the tunnel stack, and both live inside your network.

**Row A** has the right tunnel edge ranges and the right port number but omits a protocol. Port 7844 must be open for UDP as well as TCP.

**Row B** stops too early. The setup component also contacts `api.anthropic.com` on 443 TCP for token rotation, so the rule has to cover both provisioning and rotation.

**Row C** names the wrong component. cloudflared hands traffic to the proxy, and the proxy is what connects to upstream MCP servers at runtime, over whatever ports and protocols those servers are configured to use.

**Row D** should be deleted. cloudflared initiates its connections to the tunnel edge, and they are outbound-only, so a corrected row A already describes that path.

The finished table has three rows, one each for the setup component, cloudflared and the proxy.